**Which score marks the better match**

If one retrieved chunk scores 0.71 and another scores 0.72, the 0.71 chunk is the closer match to the user's query, because smaller values mean greater similarity on this scale. Reading the numbers gives a sense of the system's confidence that each result is relevant. The metric that behaves this way is cosine distance, which Claude Academy's "Claude with Amazon Bedrock" course uses for the vector search in its Retrieval-Augmented Generation (RAG) example.